A loop that manages tool use with Claude on Amazon Bedrock needs three things from each call: the response's content parts for the history, the reason Claude stopped, and readable text to print. Packing all three into one return value keeps the calling Python code simple:

```python
return {
    "parts": parts,
    "stop_reason": response["stopReason"],
    "text": "\n".join([p["text"] for p in parts if "text" in p])
}
```

This dictionary ends a helper that the developer writes, declared as `def chat(messages, tools=None, system=None, **kwargs)`, where `response` is Claude's reply and `parts` its content parts.